`"elicitation": {}` is a client capability in the Model Context Protocol (MCP). By declaring it, a client states that it can gather additional input from the user when the server requests it. In protocol version `2026-07-28`, the declaration goes into `io.modelcontextprotocol/clientCapabilities`, which the client sends in `_meta` on every request.

```json
{
  "_meta": {
    "io.modelcontextprotocol/protocolVersion": "2026-07-28",
    "io.modelcontextprotocol/clientCapabilities": {
      "elicitation": {}
    }
  }
}
```